An operations lead named Dmitri sees his weekend cleanup job fail with status 400 while removing an old agent setup. The script prints only the status number, which leaves him unable to tell one cause from another.

The Delete Environment endpoint of the Claude API (beta), `DELETE /v1/environments/{environment_id}`, has two specific error codes: `claude_code_key_creator_not_member` and `organization_on_hold`. Both arrive with HTTP status 400, so the status alone cannot separate them. The code itself is in the response body, as the value of `error.details.error_code`.

Dmitri changes the script to parse the body on failure and print `error.details.error_code` next to the status. He also keeps a fallback branch, because these two codes are not the only possible failures: this endpoint, like any Claude API method, can also return the general HTTP errors.